**Keeping default colors and fonts out of a webpage**

A person who knows which look they dislike can put that knowledge to use when requesting a site. If stock typefaces are the concern, the line "don't use default typography" addresses it. If the worry is a bland business palette, "avoid generic corporate blue" does the same for color. Instructions of this kind move the design off default choices, and the technique is simply stating to Claude what it should not do.